Several minutes is the usual wait for a first design of a physical object from Claude, and a complex object needs more time. Claude may also ask about the printer or tools at hand. The request should state the object's purpose, the dimensions it must fit, and the planned way of making it, with an optional photo or sketch attached. This is the guidance for requests to Claude 3D Builds, which is in beta for Pro, Max, and Ultra subscribers.